A restaurant chain's developer has created a credential so that an agent can process supplier invoices through an accounting vendor's MCP server under its own identity. He asks whether the work is finished or the vendor needs something from him.

One step remains on the vendor's side. With workload authorization grants (WAG), a Claude Managed Agents beta on the Claude API available by request, Anthropic sends signed grants to the MCP server's authorization server. The chain's issuer, the URL that identifies its organization in each grant, has to be registered there.

He copies `issuer` from the `auth` object returned when the `wag` credential was created. The place to enter it varies by server, so he searches the vendor's documentation or admin settings for how to accept workload authorization grants. There he registers the full URL and gives his agents access.